A paid Claude plan is the condition for researching nonprofits through Benevity's database in Claude. Pro, Max, Ultra, Team, and Enterprise all qualify. There is no Benevity account to create and no authentication step to complete. A person on one of these plans who has never signed up with Benevity can still use the Benevity connector.